Results that Claude pulls from a member's own claude.ai connectors can be held for a member to check before they appear in a Slack channel. Organizations on the Enterprise plan get this for Claude Tag, Anthropic's Claude app for Slack channels, through a control in the admin settings at `claude.ai/admin-settings/claude-tag`. Under **Claude's access**, the **Personal connectors** tab holds the option to switch on, named **Require human review of every message that uses personal connectors**.